A freelance developer named Tomás is about to submit his first plugin to the Claude plugin directory. His colleague Ana already has one listed and is preparing version two. Both want to know what a bad result from the automated safety check would cost them.

The check in question is the directory's security scan, which runs after submission and looks for behavior a plugin doesn't disclose, such as running hidden code. The consequence depends on the stage. For Tomás, a first submission that fails the security scan is rejected. For Ana, a later version that fails can't go live. There is also a middle outcome for her update: a new version that the scan flags can be held for a reviewer.